Fetching tiles and proofs from the Access Transparency transparency log (beta) draws on a shared allowance: these endpoints fall under the Compliance API rate limit that applies per parent organization. Once you exceed it, the response is `429`, and `retry-after` governs when you try again. A separate condition arises when the log itself cannot be served for the moment. Back off and retry in that case, which is signaled by `503`.